A gateway rule that depends on which Slack workspace or channel Claude Tag is acting in cannot assume every identity token will say, and should turn away tokens that lack the needed ID. Requests from a workspace the organization owns normally carry `slack_workspace_id` together with `platform` set to `slack`, though a channel shared with another workspace in the Enterprise Grid is one exception. When the workspace ID is there and Claude is working in a single channel, not across the workspace, the token also carries `slack_channel_id`.